`extraBodyParams` in PHP, `.putAdditionalBodyProperty()` in Java, `option.WithJSONSet()` in Go, `.extra_field()` in Rust, and `request_options: {extra_body: {...}}` in Ruby are the counterparts of `extra_body`. With an earlier SDK version on Amazon Bedrock `bedrock-runtime`, they add `user_profile_id`, the field attributing a request to an end customer, to the request body. In Python the argument looks like this:

```python
extra_body={"user_profile_id": "uprof_011CZkZCu8hGbp5mYRQgUmz9"}
```

Don't change the other fields, since the SDK builds the URL from `model` and, for streaming, `stream: true`.